A customer service director at an electronics retailer has three worries about letting an AI agent talk with shoppers. It might quote a wrong price, it might hand out refunds that it shouldn't, and it might keep a frustrated customer from ever reaching a person.

Each worry has a counterpart in what Anthropic lists for Claude for commerce, its offering for building consumer and merchant agents. Anthropic says that safety patterns running today's largest commerce agents are built in, under the heading "Enterprise safety on every token." It names three patterns. Pricing and availability accuracy speaks to the wrong quote. Cart and refund authority limits speak to the unwarranted refund. Escalation to a human speaks to the stranded customer. These are Anthropic's claims about the offering. The reference code her team would fork carries no service level agreement, and the company owns what it builds from it.